**I've got PDFs working with the Claude Files API in Python. I assume PNGs need a totally different source format in the message?**

They don't. In a Messages API request, any file uploaded through the Files API is pointed to with the same `source` object, `{"type": "file", "file_id": ...}`, where `file_id` is the ID returned by the upload. What changes is the outer `type` of the content block: `"image"` for a picture such as a PNG, and `"document"` for a PDF or text document.

```python
# image_file and uploaded are results of client.files.upload(...)
image_block = {"type": "image", "source": {"type": "file", "file_id": image_file.id}}
document_block = {"type": "document", "source": {"type": "file", "file_id": uploaded.id}}
```

Note the two `type` keys in each block. The inner one stays `"file"` in both cases.